**What executes a task in Claude Code self-hosting**

Suppose a Claude Code task starts from the mobile app, claude.ai, or a different Anthropic surface like an agent or a scheduled task, and it is sent to a self-hosted environment. That single task is a session, and it executes as a child Claude Code process. The parent that spawns the child is a long-lived process you deployed, which registered with the environment, got a runner token, and polls for sessions. That parent is called the runner. Team and Enterprise plans have self-hosted environments in public beta.